**Worked example: a dropped Zoom WebSocket and its reconnection delays**

The Zoom plugin in Anthropic's knowledge-work-plugins repository recommends, in its WebSocket connection guide, exponential backoff with jitter for reconnecting. Backoff doubles the wait after each attempt, and jitter adds a random amount to it. The guide's `ReconnectingWebSocket` class sets `baseDelay` to 1000 ms, `maxDelay` to 30000 ms and `maxReconnectAttempts` to 10, then computes:

```javascript
const delay = Math.min(
  this.baseDelay * Math.pow(2, this.reconnectAttempts) + Math.random() * 1000,
  this.maxDelay
);
```

Suppose the socket fires `close`. That event schedules a reconnect, as does a `connect()` call that throws. An `error` event alone schedules nothing, because that handler only logs the message. If attempts keep failing, the formula gives these waits:

| `reconnectAttempts` | Delay |
|---|---|
| 0 | 1 to 2 seconds |
| 1 | 2 to 3 seconds |
| 2 | 4 to 5 seconds |
| 3 | 8 to 9 seconds |
| 4 | 16 to 17 seconds |
| 5 to 9 | 30 seconds (capped) |

Once the counter reaches 10, the class logs "Max reconnection attempts reached" and stops trying.

Now suppose the third retry succeeds. Like every `connect()` call in this class, it fetched a fresh access token first. The `open` handler sets `reconnectAttempts` back to 0, so a later disconnect starts again from a wait of 1 to 2 seconds. Messages then resume: each one is parsed with `JSON.parse` and passed to `handleMessage(event)`, an overridable method whose default logs `event.event` and `event.payload`.